Priya, general counsel at a small logistics company, sees a comment from the operations lead on her shared NDA review. He has pointed out a scenario the review missed, and she agrees the doc should now cover it. She could retype the paragraph herself, but Claude wrote the review and can revise it.

In Claude Docs, where a review is shared and edited directly in Claude, comment threads can carry instructions to Claude. Priya replies in the same thread, makes sure **Send to Claude** is checked, and says what to change, such as adding the scenario to the list of items needing a lawyer's decision. Claude can then make the edit in the doc. The checkbox decides the audience: collaborators uncheck it to ask her a question, and she checks it to request a change.